A Claude project has separate model choices for the project conversation and for the threads Claude starts per task. The conversation's model is set under **Coordinator**, while the model and effort level for new threads are set under **Threads**. Standing rules that should reach each new thread go in **Project instructions**, and the project's sidebar name and icon are under **Name and icon**. You find all four in **Project settings**, in the General section. The Projects feature is a public beta on Pro, Max, Ultra, Team, and Enterprise.